**Keeping other customers' data out of a customer's bucket**

Data belonging to other customers can land in a customer-held bucket if the bucket is connected without one particular setting. There is only one chance to supply it, namely the moment of connection, since no later step lets you add it. That setting is the customer's user profile. On Claude Platform, set it whenever you connect a customer's Amazon S3 or Google Cloud Storage bucket for Enterprise Frontier Safeguards (EFS).